**Why did `minimum` vanish from the schema my PHP class sends?**

*I set a range on an integer for Claude structured outputs, using the Anthropic PHP SDK. In the outgoing schema the `minimum` and `maximum` keywords are gone. Is my range being ignored?*

```php
#[Constrained(description: 'Age in years', minimum: 0, maximum: 150)]
public int $age;
```

It isn't ignored; it is handled on the SDK side. Five arguments of `#[Constrained]` are SDK-validated, not API-enforced: `minimum`, `maximum`, `multipleOf`, `minLength` and `maxLength`. For each one the PHP SDK does three things. It takes the constraint out of the schema that it sends, appends it to the field's description, and validates the response against it.

So Claude receives a simplified integer field with the range mentioned in its description, and the check against 0 and 150 happens in your code once the response arrives.